A cost accountant notices that the ERP and the shop-floor MES report different labour hours for the same job, and he asks Claude to just use whichever is right. The custom-connector skill in Anthropic's Claude for Manufacturing plugin tells Claude not to pick silently. When two systems both claim to be the source of truth for the same record, Claude surfaces the conflict, because choosing is "a business decision, not a mapping decision." The skill lists two other cases that Claude can't resolve through engineering. If vendor terms prohibit third-party access or direct schema reads, Claude stops, since that is a legal question for the customer. If ITAR or export-controlled data is in scope, it is a blocking gate, and Claude is told not to proceed without explicit clearance.